A developer testing a Claude-powered SQL assistant set up his evaluation script to run any failed test case a second time. The pass rate rose nicely. A colleague then asked which of the two tries the score reflects, and he found that the script simply kept whichever came last.

When an eval runner re-runs whole failed cases, it needs an explicit decision about which attempt's grade lands in the results. The default is strict: a case that passed only on retry counts as a fail. Under that rule, a query that the assistant got wrong first and right second is recorded as failed.

Usage follows its own rule. Whichever grade lands, every attempt's token usage is counted, so both tries appear in the totals. This case-level decision is separate from retrying a transient 429 or 529 from the Claude API, which is handled with jittered backoff and capped attempts.